**Why the lock snippet belongs in two places on a managed machine**

Placing the `allowManaged*Only` locks, their allowlists, and `parentSettingsBehavior: "merge"` only in the Claude Code managed settings file can leave them unused, because another client-side source may take the file's place for most keys by default. Dropping the file isn't the fix either: on Windows, Claude Code can turn to it when it's unable to read the registry. The whole snippet goes in both locations. The source that displaces the file is an OS policy, for example an HKLM registry policy or a managed-preferences plist.